**Q: I'm new to this plugin. For children's services, does the policy monitor only look at the notice posted online?**

No, it looks at two notices. When the regulatory footprint includes COPPA, which the skill describes as an operator of a service directed to children under 13, the policy-monitor skill in Anthropic's claude-for-legal privacy-legal plugin diffs practice against both the direct notice to parents and the online notice (16 C.F.R. § 312.4). It flags outputs implying that new data categories are being collected from children, that there are new third-party disclosures, or that the verifiable-parental-consent mechanic has changed. The regulatory footprint is the section of the plugin's config that lists which regimes apply.